A sales operations manager is tired of copying meeting notes into customer records by hand, then writing the weekly report from the same notes. She wants assistants that can read her company's systems and update them, and she cannot code.

Dust is built for this kind of work. A European software startup and Claude Platform customer, Dust describes its product as a multiplayer AI platform for human-agent collaboration. It gives a company a shared workspace where teams build, deploy and manage AI agents connected to their company knowledge, tools and workflows. The agents are model-agnostic, meaning they are not tied to one AI model. According to Anthropic's Dust case study, they read from a company's stack and write back to it, updating the CRM, drafting a report or kicking off a workflow, and none of this requires writing code.